On Priya's internal dashboard, a single request for advice from a bigger model shows up as "$131". She printed the cost value with a dollar sign in front, and now her manager is asking why one short review cost that much.

The number is being misread. In Claude Managed Agents (beta header `managed-agents-2026-04-01`), `usage.list_cost` reports the list-price cost of a thread or session, and its `amount` is an integer string in minor units of USD. The string "131" means $1.31. To display dollars, Priya converts the string to a `Decimal` and divides by 100. In Python:

```python
from decimal import Decimal

def usd(money) -> str:
    return f"${Decimal(money.amount) / 100:.2f}"

print(usd(thread.usage.list_cost))
```

Here `thread` is a retrieved advisor thread, meaning one consultation with the more capable model. The same helper formats a session's `usage.list_cost`.